The Foundation tier is the first of three capability tiers (Foundation, Enterprise, Advanced) in Anthropic's guide "Zero Trust for AI Agents." It represents the minimum viable security appropriate for smaller deployments or initial implementations. Depending on an organization's size and needs, Foundation might meet its risk tolerance on its own. The guide cautions that, for most, Foundation will only satisfy the risk requirements of small businesses and teams.